`ContentBlock` is the type of each item in a reply's `content` in the Anthropic Rust SDK (beta). Matching on it gives access to content other than text: `ContentBlock::Thinking(block)` exposes `block.thinking`, `ContentBlock::Text(block)` exposes `block.text`, and a `_ => {}` arm skips the rest.

```rust
for block in &message.content {
    match block {
        ContentBlock::Thinking(block) => println!("Thinking: {}", block.thinking),
        ContentBlock::Text(block) => println!("{}", block.text),
        _ => {}
    }
}
```

If only the text of the Claude API reply matters, `message.text()` returns it without a loop.